**Cancelling `events/stream` in MCP**

`events/stream`, the push subscription request of the Model Context Protocol Events extension (SEP-3415, created 2026-10-05), is cancelled differently per transport. On Streamable HTTP the client aborts the request stream, and no result is sent. On stdio the client sends `notifications/cancelled` with the request's `requestId`. Either way the server MUST stop delivering events and release the associated resources. A stdio server MAY then send `StreamEventsResult`, the empty final response, but omitting it is expected because servers SHOULD NOT respond to cancelled requests.